**Self-check quiz: Claude API limits for a developer's first week**

**1. An organization created yesterday sees limits lower than the published standard ones. Is something misconfigured?**
Probably not. New organizations, and those with limited usage history, may start in the Evaluation tier. Its lower limits are part of Anthropic's protection against fraud and abuse, and they increase automatically as the organization accumulates history.

**2. After a rate limit error, does capacity come back all at once at a fixed moment?**
No. The Claude API rate-limits with the token bucket algorithm, under which capacity is refilled continuously until it reaches the organization's maximum. Fixed-interval resets do not occur.

**3. Which kind of limit concerns money, and which concerns traffic?**
A spend limit bounds the cost an organization can incur for API usage in a month. A rate limit bounds the number of API requests it can make over a defined period of time.

**4. Two teams share one organization but use separate workspaces. At what level do Anthropic's limits apply?**
Service-configured limits are enforced at the organization level. The organization can additionally set user-configurable limits for its workspaces, which gives it a way to bound each team.

**5. A project moves to Claude Platform on AWS. Do the documented rate limits stop applying?**
They continue to apply. What changes is billing and limit management, which work differently on that platform.

**6. Can that AWS project use fast mode?**
It cannot, because fast mode is not available on Claude Platform on AWS.